**`CLAUDE_CODE_DISABLE_FILE_MENTIONS`**

`CLAUDE_CODE_DISABLE_FILE_MENTIONS`, set to `1`, stops Claude Code from expanding `@` mentions of files and directories. In place of the expansion, Claude receives the mentioned paths together with a note to read them using its file tools. This environment variable requires Claude Code v2.1.299 or later, and it is ignored in project and local settings.

```bash
export CLAUDE_CODE_DISABLE_FILE_MENTIONS="1"
claude
```